**Per-category counts for a finished subagent**

An app built on the TypeScript Agent SDK can get a numeric breakdown of a finished subagent's tool activity through `readCount`, `searchCount`, `bashCount`, `editFileCount` and `otherToolCount`, along with `linesAdded` and `linesRemoved`. A further number, `frameCount`, may or may not be included. All of these sit inside one object that appears only on the `status: "completed"` form of the `Agent` tool's `AgentOutput` and is itself optional: `toolStats`.

```typescript
// out: AgentOutput
if (out.status === "completed" && out.toolStats) {
  console.log(out.toolStats.linesAdded, out.toolStats.linesRemoved);
}
```